**Q: I'm just starting out and would like to try a Haiku model for a little agent that reads webpages through the TypeScript SDK. Can I pick whichever Haiku version I like?**

Only one Haiku version qualifies: Claude Haiku 5.5. No other Claude Haiku model is supported by the browser and computer use SDK toolsets, the Python and TypeScript classes that let Claude work in a browser or on a desktop through a driver you supply.

Your platform won't limit that choice, because Claude Haiku 5.5 is listed wherever the toolsets are offered: the Claude API, Amazon Bedrock, Claude Platform on AWS, Claude Models on Google Cloud (Anthropic managed and Google managed) and Microsoft Foundry (hosted on Anthropic or on Azure). The toolsets are in beta and run through the Messages API.